When a visual in a Claude chat changes or disappears as the conversation moves on, that matches how Anthropic described the feature: it called these visuals temporary. They are placed within the flow of the conversation, not in a side panel. Both traits belong to Claude's in-line interactive charts, diagrams and visualizations, the beta feature announced on March 12, 2026.